When one on-call shift ends and another begins, the person taking over needs a triage-ready account of the week posted in the incident channel. A request for a shift summary, a request to "catch the next on-call up", or the firing of the weekly routine all call for the same job. In Anthropic's On-Call Kit (GitHub repository anthropics/oncall-kit), Claude's instructions for that job live in a skill, meaning a markdown file covering one task, named `handoff` and kept at `skills/handoff/SKILL.md`.